Claude for commerce's merchant agent, built for the people running a store, does content, marketing, and pricing work. Using material that the operator supplies, it improves listing content and fixes catalog data. It drafts marketing campaigns that include audiences, placements, and budget. It recommends price changes and promotions within the store's guardrails and shows a margin preview with them. Each resulting write is a staged change that needs a person's approval outside the conversation. Claude for commerce is an open-source blueprint for commerce agents on Claude.